**Why doesn't my approval callback see every tool call?**

*I put my checks in `canUseTool`, expecting it to act as a gate on all tool use in the Claude Agent SDK. Claude read several project files, and the callback never ran.*

`canUseTool` isn't a gate on every call. The permission evaluation flow checks deny rules, the permission mode and allow rules before it reaches your callback, and any of those earlier steps can allow or deny a call without the callback running. File reads inside your working directories are one example of calls that run without it.

To check those calls, register a `PreToolUse` hook. That hook can allow, deny or modify calls that never reach `canUseTool`. Keep the callback for surfacing approval requests and questions to the user.